**Capability questionnaire: Claude Models on Google Cloud (Anthropic managed)**

These are sample answers for a platform evaluation of the Claude API as run by Anthropic and accessed through a Google Cloud project.

| Question | Answer | Detail |
|---|---|---|
| Can services authenticate with API keys? | No | Google Cloud credentials replace all keys, Admin API keys included. |
| Can workspaces be managed from code? | Yes | Use the Admin API, or the Claude Console. |
| Is our existing Anthropic organization reused? | No | Setup creates a new one for the project. |
| Does restricted beta access follow us? | No | For betas open only to selected organizations, the new organization needs its own access. |
| Does HIPAA readiness follow us? | No | It is enabled per organization and is permanent once enabled. |
| Are Claude Managed Agents self-hosted sandboxes (beta) available? | Yes, with extra work | Write your own worker that calls the Environments Work endpoints directly, with the IAM permissions for environments. |
| Do the pre-built sandbox workers run here? | No | This covers the workers in the `ant` CLI and in the Python, TypeScript, and Go SDKs. |
| Do memory stores (beta) work in self-hosted sandboxes? | No | Run that session in a cloud environment. |
| MCP tunnels? | No | Not available on this offering. |
| Linked billing (beta)? | No | Not available on this offering. |
| Workload authorization grants (beta)? | No | Not available on this offering. |
| Signing in with Claude (beta)? | No | Create the app in an organization on the first-party Claude API. |